**Is there a flag that marks a server tool call as pending?**

*Parsing raw Messages API JSON in Python for an async tools loop. I need to know whether a server tool or MCP connector call still lacks its result.*

Work it out by matching IDs. Go through the response's `server_tool_use` and `mcp_tool_use` blocks. A call has no result when no later block in that same response has the call's `id` as its `tool_use_id`.

```python
def pending_calls(blocks):
    pending = []
    for i, block in enumerate(blocks):
        if block["type"] in ("server_tool_use", "mcp_tool_use"):
            later = blocks[i + 1:]
            if not any(b.get("tool_use_id") == block["id"] for b in later):
                pending.append(block)
    return pending
```

If the list isn't empty, the API runs those calls on your next request, and the response's `stop_reason` determines what that request should contain.